**Q: Say a market size figure shows up on three slides and gets corrected on one. My understanding is that Anthropic's pitch-deck skill has Claude fix the other two as well. True?**

True. The pitch-deck skill in Anthropic's financial-services repository tells Claude that if a metric is updated on one slide, all occurrences must be updated. That instruction is one of three for data that appears on multiple slides. Claude is also told to use identical figures, formatting and terminology wherever the data is repeated, so the wording and presentation have to agree along with the number. During validation, the skill directs Claude to cross-reference the slides to catch any mismatches.